**Expired sign-in in Claude Code**

An expired sign-in is one reason Claude Code shows its login prompt during first-launch setup even though the user signed in earlier. Normally an earlier sign-in can let setup skip that prompt. If the sign-in has expired and Claude Code can't refresh it, the prompt appears, and the fix is to log in again right there.